A designer pairing with an engineer on a travel-itinerary agent finds the terminal hard to follow during their working sessions. The engineer is considering building a small page just to display what the session is doing.

That page isn't needed. The Anthropic CLI command `ant beta:sessions connect`, an interactive session viewer, accepts a `--web` flag that gives a local viewer for the session:

```
ant beta:sessions connect --web
```

One caution applies. The local viewer is subject to rules about its URL and about its lifetime. Before bookmarking the address, passing it along or planning to leave the viewer running, the engineer should read those rules in the command's reference and not assume how long the viewer lasts or how its URL may be used. Without the flag, the command remains the terminal viewer, with its keybindings and its prompt to allow or deny tool calls.